An internal admin panel for a coworking-space chain is written in a language with its own small HTTP client. Its developer needs the raw URLs to view a machine identity, edit it, and grant or withdraw its access to a Claude workspace.

That machine identity is a Workload Identity Federation (WIF) service account, and the Claude Admin API at `https://api.anthropic.com` exposes these routes for it:

| Action | Method and path |
| --- | --- |
| Read the account | `GET /v1/organizations/service_accounts/{service_account_id}` |
| Update the account | `POST /v1/organizations/service_accounts/{service_account_id}` |
| View workspace memberships | `GET /v1/organizations/service_accounts/{service_account_id}/workspaces` |
| Add an explicit membership | `POST /v1/organizations/service_accounts/{service_account_id}/workspaces` |
| Remove a membership | `DELETE /v1/organizations/service_accounts/{service_account_id}/workspaces/{workspace_id}` |

Updates use `POST`, and only the removal puts the workspace ID in the path. Each call needs the API version header and an `org:admin` OAuth token in `authorization: Bearer`. Admin API keys don't work on these routes. Membership in the default workspace is implicit for every service account.